A Function member deciding where to focus can ask Claude, "Which health categories are most out of range in my labs?" One who wants a general health summary can instead write, "Summarize my overall Function lab results". Both requests depend on having enabled the Function Health connector, which United States users on Claude Pro, Max, or Ultra can add.